**`sessions.create` fails with `model_not_budgetable`. Why?**

At least one model that the session is able to run has no public list price. Claude Managed Agents (beta header `managed-agents-2026-04-01`) enforces a session budget, the spend cap you pass in the `budget` field, by tracking token cost at public list prices. For a budgeted session to be created, every model it can run therefore needs such a price. A single model without one is enough to make the create call fail with `model_not_budgetable`, so review all the models the session could run.